What Claude can do in a Resolve environment is bounded by the existing Resolve permissions of the technician who is signed in, since it acts on that person's behalf. Creates, updates and session actions are left to the user for approval, and reads never alter data. These are the terms stated in the Claude marketplace listing for the LogMeIn Resolve connector, which brings the Resolve device management platform into Claude.